**Reply to a product manager: what to expect from the Claude cost search**

Hi Dana,

You asked what the search will cost and whether savings are guaranteed. We test combinations of Claude model tier and effort level against our eval, looking for the cheapest one that clears a quality floor we fix beforehand. We start with the highest cost-plausible new-generation tier at low effort, drop a tier after a pass, and raise effort after a fail.

On spend, the first run has a bounded budget because it is the top tier's cheapest setting. If it fails, I cannot give you a ceiling for the next few runs. Until something passes we have no incumbent cost to prune against, so raising effort on that top tier is cost-unbounded by construction.

On savings, there is no guarantee. Should the top tier miss the floor at every effort level, our eval is at or above the capability frontier of the models. Upgrading would then be about quality, and I would stop looking for savings and tell you so.

You also suggested starting the document tagger on a small tier. Our preliminary diagnostic found it input-heavy, single-shot and flat with respect to effort. For that class of workload the per-token price dominates, so your instinct about the likely result is reasonable. We expect to step down the tiers quickly, and I am reserving its repeat runs for the lower tiers. The starting point stays the same, though, because the diagnostic allocates repeats and never moves the entry.

The research agent is output-heavy, multi-turn and effort-sensitive, so its repeats go to the top tiers at low effort.

Best,
Ilan